The networking team at a game studio needs a few more weeks to fix its LLM gateway, which drops the safety decisions that the model provider sends back. Meanwhile, the IT administrator wants developers to keep working in Claude Desktop.

A temporary option is to turn off server-side Auto mode checks. In Auto mode, a safety check reviews Claude's actions, and on a gateway the provider does that review by default. Setting `inferenceGatewayAutoModeServerChecks` to `false` has Claude Code's built-in safety check review Auto mode's actions. It also stops the review of shell commands in **Manual** mode.

The administrator should keep the setting off only until the gateway meets the requirements for Auto mode checks, because the built-in safety check ends for all organizations on February 16, 2027. The change applies once each user quits and reopens Claude Desktop, and it isn't available on devices that a Claude apps gateway configures.